A client handling failed Plugin version uploads cannot always rely on the HTTP status alone, since a 400 may stand for `cmek_key_disabled`, `cmek_key_network_blocked` or `unsupported_charset`. A 403 can carry `sandbox_egress_restricted`, a 409 `skill_name_taken` and a 503 `registration_pending`, and general HTTP errors remain possible too. The specific code is read from `error.details.error_code` in the response to Create Plugin Version, a Claude Plugins API call for Claude Enterprise organizations (not Claude Platform/Claude Console or HIPAA-readiness organizations).